Garner Health pushed Claude Code auto mode as the default to all 550 of its employees via managed settings, the settings through which admins can pin an organization-wide default. Anthropic described the rollout in its August 7, 2026 article on auto mode, a permission mode in which a classifier reviews each tool call instead of the user being prompted. According to Anthropic, the move standardized a company-wide software development lifecycle (SDLC) that no longer depends on hand-curated command allowlists.